Markers on scanned floor plans began landing beside the doors instead of on them after an architecture tool moved to Claude Haiku 5.5. No request failed and nothing was logged. The tool asks Claude where each door is, then stretches the returned positions back to the scan's original size using a hard-coded 1,568.

That number belongs to the standard image tier of Claude Haiku 4.5 and earlier Haiku models, which downscales images above 1,568 pixels on the long edge or 1,568 visual tokens. Claude Haiku 5.5 uses the high-resolution tier, which downscales above 2,576 pixels on the long edge or 4,784 visual tokens.

Code that rescales point or bounding-box coordinates must use Claude Haiku 5.5's long-edge and visual-token limits. Other limits can make the coordinates wrong with no error, so the developer should update both constants.